A hiking-trail guide has a website and a mobile app, and both should accept Claude accounts. For mobile, the developer's shortcut is to open a browser and ask the back end every two seconds whether login has finished.

The feature is signing in with Claude, now in beta. On the login page, the developer adds a Claude sign-in button. For each click, the app sends the user to Claude, exchanges the returned code for an ID token, and finds or creates the hiker's account.

The mobile shortcut has to be dropped. A desktop, mobile, or CLI app that waits for the sign-in's result must not get that result from the developer's back end, and polling is an example of doing so. With that design, someone else could sign in as the user.